**Q: How do I change when Claude Code compacts, only for the model I'm using, and have it stick after I restart?**

Run `/autocompact` with a size inside your session:

```text
/autocompact 500k
```

This sets the auto-compact window, meaning how full the context gets before compaction, for the current model. Claude Code applies it to the session you're in and writes it to your user settings under that model in `modelSettings`, so later sessions pick it up. Per-model saving applies from v2.1.288.

One exception: a higher-priority settings scope, such as managed settings, may define its own window for that model or for all models. In that case your value is still saved, but the session stays on that scope's window, and the command tells you so.